# Worked example: a failed final quiz, a course update and an unsent form on Claude Academy

Priya is taking a course on Claude Academy, Anthropic's learning site at academy.claude.com, and wants its completion badge, the credential issued for passing the course's quizzes.

**Monday: she fails the final quiz.** She had passed all the lesson quizzes. Those passes and her lesson progress are kept, so the final quiz is the only thing she has to retake. Retakes are unlimited and she could try again immediately. The one thing that would stop her is having hit the daily limit on completion badges, and in that case the quiz would open again at midnight US Pacific time. She decides to review first.

**Wednesday: the course is updated.** Priya returns and sees a new lesson with a quiz. Learners caught mid-course may occasionally have new or changed lessons or quizzes to finish before the badge is issued, but they never start over, and her earlier passes still count. Her colleague Tom completed the course last month. His badge stays valid, and he doesn't need to redo the course unless Anthropic announces otherwise.

**Thursday: she passes.** She clears the new quiz and then the final one. A feedback form appears, and she closes the tab without submitting it. The badge is unaffected, because it was issued the moment she passed the final required quiz, ahead of any feedback step. She finds it on the Your learning page.